**Seeing and interrupting Claude's work in a Slack thread**

In a Slack channel thread, people can tell that Claude is still busy from Slack's own Working indicator, which remains visible until the work is done, and they can interrupt the task with the Stop button. These came with a native thread title on September 22, 2026. A brief channel message was introduced too: under the guest settings Restrict or Channel only, it appears if Claude's way of responding changes because a guest arrived or the final guest left. The Claude Code 2.1.280 release listed these additions under Claude Tag.